Three entries in a conversation summary puzzle Andrei, who develops a sales assistant: one has only a name, one has only a server, and one has both. He wants to label each correctly in his admin panel.

They come from `tool_changes` on a `compaction` block (a summary standing in for earlier messages) under the compact-2026-09-04 beta of the Claude API's Messages API. A `tool_reference` points to one tool by the `name` the model uses to call it, either declared in `tools` or defined by an earlier `tool_addition` block. An `mcp_tool_reference` points to one MCP tool by `server_name` and its `name` on that server. An `mcp_toolset_reference` covers every tool in the toolset of the MCP server given by `server_name`.

```json
[
  {"type": "tool_reference", "name": "quote_price"},
  {"type": "mcp_tool_reference", "server_name": "crm", "name": "find_lead"},
  {"type": "mcp_toolset_reference", "server_name": "calendar"}
]
```

All three kinds go back unchanged with the block.